# Design note: task lifetime on a remote MCP server used by Claude Code

**Context.** Our HTTP MCP server runs long exports. It answers Claude Code's `tools/call` with a task under the MCP tasks extension, and Claude Code then polls `tasks/get` with the `taskId`.

**Accept first, work second.** For HTTP servers and claude.ai connector servers, the task answer has to start inside Claude Code's per-request timer. The handler therefore records the job and returns the task object before any export work begins.

**Tasks outlive connections.** After a user resumes a session, Claude Code's questions about a task arrive on a new connection. Task records are keyed by `taskId` and readable from any connection.

**An exit is not a cancellation.** Claude Code sends `tasks/cancel` in cases such as Claude or the person stopping the task while the server is connected. It sends no `tasks/cancel` on exit, so the server keeps running the job and stores the result for a later resume.

**Retention is ours to honor.** Every task object includes `createdAt`, `lastUpdatedAt` and `ttlMs`, as the extension requires. `ttlMs` reports how long the server keeps the task, counted from creation, and `null` is permitted. Claude Code does not discard a task when that time passes, so status checks can still arrive afterward.

**`-32602` is reserved for forgotten tasks.** Claude Code interprets this JSON-RPC error on a status check as an unknown task ID. Outside the cloud, a background task gets up to five minutes of repeated requests, after which Claude hears that the outcome is unknown. In cloud sessions and claude.ai chats, roughly five minutes of retries end in a report that the server no longer knows the task.